**We have lots of Claude API keys. After I revoke one, is there something in the response that helps me recognize which key it was?**

Look at `partial_key_hint`. In the Claude API reference's example response for Revoke API Key (the beta organization endpoint `POST /v1/organizations/api_keys/{api_key_id}/revoke`), that field is a shortened form of the key with an ellipsis in the middle. The same example gives `key_type` as `"user"`. Here is an excerpt:

```json
{
  "key_type": "user",
  "name": "Developer Key",
  "partial_key_hint": "sk-ant-api03-R2D...igAA"
}
```

The response also includes the key's `id`. It arrives only after you have sent the request, and revocation can't be undone, so confirm the ID beforehand.